An API error is the outcome when a bare prompt such as the one below, with no turn markers, is sent as a text completion request to Claude:

```
"Summarize this article."
```

What it lacks are the `\n\nHuman:` and `\n\nAssistant:` turns, which mark where the person's input begins and where the assistant's response begins. This requirement belongs to the Text Completions API, as described in a reference answer used for evaluation in the Claude Cookbook's retrieval augmented generation guide, published July 2, 2024.